"First visible output" in a Claude API response refers to one of two events: the first text, or the start of a tool call. Either is something a person or the application can use. If the model thinks first, neither event happens until the thinking is done, whatever the display setting for thinking is. A display setting can even delay the first text, so changing it is not a free latency gain.